**Remote MCP servers in a plugin's `.mcp.json`**

A remote MCP server is a server that a Claude plugin references by URL in its `.mcp.json` file to give Claude a product's tools. In claude.ai chat and in Cowork, the entry appears under **Connectors** on the plugin's page. It works only after the person adds or connects it there and signs in through the server's OAuth flow. Claude Code behaves differently and connects to the remote server directly.